**Q: My team does legal research across more than one jurisdiction. I assumed the Legora MCP server for Claude can scope research to a jurisdiction, and that it works everywhere. Is that right?**

Half of that matches Legora's listing on the Claude marketplace. The Legora MCP server, which is how the Legora plugin connects to Claude, does support legal questions and jurisdiction-scoped research, meaning research limited to a particular jurisdiction. The second assumption goes too far, though. The listing says the server uses Legora's legal research capabilities "where available," so coverage is conditional on those capabilities being available and is not promised for every case.